**Navigating sessions and transcripts in Claude Code 2.1.139**

Bringing back the session tab closed most recently in VS Code takes one shortcut since Claude Code 2.1.139: Cmd/Ctrl+Shift+T, controlled by this setting:

```
claudeCode.enableReopenClosedSessionShortcut
```

For moving through transcript view, `{` and `}` jump between user prompts, `?` brings up keyboard shortcuts, and `v` toggles the shortcut panel. To adjust how fast the mouse wheel scrolls while watching a live preview, the release added the `/scroll-speed` command.